**A working starting point for deck generation in Python**

Anyone who needs a three-slide presentation from Claude Opus 5.6 can send this Messages API call and replace `X` with a topic:

```python
response = client.messages.create(
    model="claude-opus-5-6", max_tokens=16000,
    container={"skills": [{"type": "anthropic", "skill_id": "pptx", "version": "latest"}]},
    tools=[{"type": "code_execution_20260521", "name": "code_execution"}],
    messages=[{"role": "user", "content": "Create a 3-slide presentation on X"}],
)
```

The deck is written inside the execution container, and the response carries a file ID for it. The mechanism is an Agent Skill, a package of task instructions and files: here Anthropic's pre-built `pptx` skill, run by the `code_execution_20260521` tool.